**Q: First launch of the MCP Inspector web client, and there are already three servers listed. I never added them. Where are they from?**

They are samples. When the MCP Inspector's web backend creates a new catalog (its writable server list), it seeds three entries under `mcpServers` so a first launch has something to connect to right away. Two are stdio servers started with `npx`, and one is a remote `streamable-http` server:

```json
{
  "mcpServers": {
    "filesystem-server-default": {
      "type": "stdio",
      "command": "npx",
      "args": ["-y", "@modelcontextprotocol/server-filesystem", "/tmp"]
    },
    "everything-server-default": {
      "type": "stdio",
      "command": "npx",
      "args": ["-y", "@modelcontextprotocol/server-everything"]
    },
    "example-server-default": {
      "type": "streamable-http",
      "url": "https://example-server.modelcontextprotocol.io/mcp"
    }
  }
}
```

This happens only when the catalog file doesn't exist yet.